An agent that adds a tool definition on its eighth call, or rewords an earlier message, may find its time to first token rising again on the Claude API. The same can follow from moving to another model or altering a request setting. Each of these changes can restart the prompt cache, so the prefix has to be reprocessed. The remedy has two parts: a configuration that stays constant, and an append-only history in which nothing already sent is modified.